**Can I share our existing Azure key vault and just scope the agent server to its prefix?**

*I figured the `prefix` setting would keep the self-hosted Claude Managed Agents server away from our other secrets.*

On Azure, the prefix doesn't bound the permissions. An Azure role applies to an entire key vault, so it can't be narrowed to secret names that start with your prefix. Give the deployment a dedicated key vault, and make sure that it uses Azure role-based access control. Then grant access in three steps:

1. In the release archive, replace `SUBSCRIPTION_ID` in `iam/azure-key-vault-role.json`.
2. Create a custom role from that file.
3. Assign the role, on that key vault, to the identity the server runs as.

Afterwards, run `cma-server validate-store` against the key vault before you rely on it for vault credential secrets.